Anthropic's burst query for Security posture groups attestation activities by organization and user, then flags groups with many distinct changes inside a sliding window:

```sql
type == "org_security_control_attestation_updated"
AND actor.type == "user_actor"
| group by organization_uuid, actor.user_id over a sliding 1 hour of created_at
| where count(distinct id) >= 10
```

It runs in a security information and event management (SIEM) system over Compliance API Activity Feed activities. The threshold of 10 is an example, and so is the 1-hour window; pick both from your organization's own activity.